**Gateway-delivered settings versus local managed sources**

Settings delivered by the Claude apps gateway rank first on a device that also has an MDM-delivered policy or a local `managed-settings.json`. Once the gateway delivers settings, Claude Code by default ignores most keys in those two local sources. The word "most" matters, because certain keys are read from every admin source, whether local or gateway-delivered. Examples are the sandbox lock keys, `forceRemoteSettingsRefresh` and `env`.